A newsletter editor covering consumer gadgets wants the Claude model whose built-in knowledge runs as late as possible. Her current method is to assume that one model must be the single freshest and to hunt for it by name.

The measure she needs is the knowledge cutoff, which is the date up to which a model's training data extends. Among the cutoffs that Anthropic lists in the Claude Help Center, the most recent is June 2026, and five models share it: Claude Fable 5.2, Claude Fable 5.1, Claude Opus 5.5, Claude Sonnet 5.5 and Claude Haiku 5.5. On this measure the five are tied, so she can pick among them on other grounds using the Models overview page in the Claude Docs. Any of the five may be unaware of gadgets announced after June 2026 and may not have accurate information about them.